Ana is writing an admin screen for a construction company that should mark each Claude setting in a Slack channel as either "chosen here" or "handed down from above." Her first draft treats any non-empty value as chosen here, and the labels come out wrong whenever she requests the effective values.

The fix is the `sources` field in the response of the Claude Tag Get Slack Channel endpoint (`GET /v1/organizations/claude_tag/slack_channels/{id}`, beta). By default `settings` shows what the channel stores; with `include_inherited=true` it shows what applies after the settings levels above the channel are considered. In both cases `sources` names the settings level that each value comes from. A caller distinguishes the channel's own value from an inherited one by that source, not by whether the value is null, so Ana's labels should be driven by `sources`.